The `limit` query parameter on the Compliance API Activity Feed, set to `1`, returns only the organization's most recent event. Any key carrying the `read:compliance_activities` scope can make this cURL call to `GET /v1/compliance/activities`:

```bash
curl --fail-with-body -sS \
  "https://api.anthropic.com/v1/compliance/activities?limit=1" \
  -H "x-api-key: $ANTHROPIC_COMPLIANCE_ACCESS_KEY" \
  -H "anthropic-version: 2026-10-21"
```

A successful response is a JSON object with four fields: `data`, which is an array of `Activity` records, plus `has_more`, `first_id`, and `last_id`.